Stage 1 (Default Attack Surface Reduction) of the Claude Security plugin's attack-surface-analysis skill places one hard requirement on reachability gates, the changes that put code out of an attacker's reach. The requirement reads: "a fresh default install behaves identically with every gate applied." Claude is told that its job in designing gates is to maintain the developer's original intent while reducing what is reachable.